Most models that support fast mode, Claude's faster inference configuration, need no beta header: Claude Opus 5.5, Claude Opus 5.6, Claude Mythos 5.2 and Claude Fable 5.2 all work without one. The single exception is Claude Opus 5 in the Messages API. Beta headers give access to experimental features before they join the standard API, and a fast request to Claude Opus 5 must carry the one named `fast-mode-2026-02-01`.